The MongoDB Atlas fraud-review cookbook for Claude Managed Agents uses fraud review only as its worked example, and its patterns are vertical-agnostic, meaning they are not tied to one industry or task. Two things change when the design is reused: the MongoDB collection and the agent's tools. With those swapped, the same shape serves a support agent, a research agent or an operations agent.